The anthropics/claude-for-financial-advisors repository is, in the words of its security policy, "a reference implementation and is not actively monitored." The policy separates receiving a report from fixing the problem. Reports submitted through HackerOne do reach Anthropic's security team. Fixes to this repository, which holds the Claude for Financial Advisors plugin, are made on a best-effort basis and are not guaranteed.